`anthropic.BashCodeExecutionToolResultBlock` is the result block that the non-beta `CodeExecutionTool20260521Param` tool returns in the Anthropic Go SDK. Its `Content` is a union, so the type comes first: when `b.Content.Type` equals `"bash_code_execution_result"`, read `Stdout`, `ReturnCode` and the generated files. With any other type, the error is in `b.Content.ErrorCode`.

```go
case anthropic.BashCodeExecutionToolResultBlock:
    if b.Content.Type == "bash_code_execution_result" {
        fmt.Println("stdout:", b.Content.Stdout, "exit:", b.Content.ReturnCode)
        for _, output := range b.Content.Content {
            fileIDs = append(fileIDs, output.FileID)
        }
    } else {
        fmt.Println("error:", b.Content.ErrorCode)
    }
```